`boto3.client(service_name="bedrock-runtime")` creates a client in Boto3, the AWS SDK for Python, that can call Claude on Amazon Bedrock as an alternative to Anthropic's SDKs. Its `invoke_model` method takes a JSON string as `body` and the model as `modelId`, and the reply's `body` is read and parsed to reach `content`. Claude Opus 5.6 is a Covered Model, so meet its data retention requirement before calling it.

```python
import boto3
import json

bedrock = boto3.client(service_name="bedrock-runtime")
body = json.dumps(
    {
        "max_tokens": 256,
        "messages": [{"role": "user", "content": "Hello, world"}],
        "anthropic_version": "bedrock-2023-05-31",
    }
)

response = bedrock.invoke_model(
    body=body, modelId="global.anthropic.claude-opus-5-6"
)
print(json.loads(response.get("body").read()).get("content"))
```